Tomasz, an LLM student who used to work in software, likes to know what a tool records about him. The first questions of his new study assistant's setup weren't about his classes at all, and he wants to know why and where the answers went.

In the law-student plugin from Anthropic's claude-for-legal repository, the cold-start-interview skill starts with Part 0, two quick questions asked before any about study habits: who is using the plugin, and what is connected. The skill says these "shape how the plugin works, not what it can do."

The skill has Claude write the answers to the plugin's config file, `~/.claude/plugins/config/claude-for-legal/law-student/CLAUDE.md`, under two headings:

```
## Who's using this
## Available integrations
```

Tomasz can open that plain-text file to see his role under the first heading and his connector status under the second.